**Nobody on my team called a delete endpoint, yet the Compliance API says an artifact we'd already indexed isn't found. What else could have removed it?**

A Compliance API delete call is only one route. A retention policy can also remove content, and for a file or artifact, a user might have deleted its chat in claude.ai. A 404 whose message names a resource or a resource type means that the ID in the path does not exist or was already deleted. Compliance API deletes are permanent, so a 404 on an ID that you knew before usually means the content is gone. Exceptions exist: files and projects in the new projects experience, for example, can return 404 while they still exist.